**One container per session when memory stores are attached**

Self-hosted Claude Managed Agents sessions that each get a container and attach memory stores need the work split in two. Polling stays on the host, through `ant beta:worker poll --on-work` or the SDK poller. Inside the container, `ant beta:worker run` is the wrong choice because the `ant` CLI worker doesn't mount stores, so a Python, TypeScript or Go SDK worker takes its place. Signals must lead to cancellation so that changes are uploaded when the container stops. In TypeScript, with `controller.abort()` called on SIGTERM and SIGINT:

```typescript
new EnvironmentWorker({ client, workdir: "/workspace", signal: controller.signal }).handleItem()
```

The Python equivalent is `EnvironmentWorker` with `handle_item()`.